# Decision guide: should Claude ask a discovery question?

Step 2.6 of the Clinical Trial Initialization Skill, in the clinical-trial-protocol skill of Anthropic's `anthropics/healthcare` GitHub repository, covers optional discovery questions. These are follow-up questions about the intervention, meaning the device or drug to be studied, asked after the basic details have been collected. The rules that the skill gives Claude can be read as a series of checks.

**Check 1: Is the information already clear and complete?** If so, Claude is told not to ask. Extra questions are permitted only when the initial information is unclear, ambiguous or missing critical details needed for protocol development.

**Check 2: Does one of the five listed situations apply?**
- The intervention description is vague or lacks technical details.
- The intended use could apply to several different clinical scenarios.
- It is unclear what the primary clinical objective should be.
- The patient population or disease stage is ambiguous.
- Key information about how the intervention works is missing.

**Check 3: Can the answer reasonably be inferred?** A question whose answer can be worked out from what the user gave should be dropped.

**Check 4: Will a later step gather it?** Specific endpoints and sample sizes are the examples given of information that is collected later, so they stay out of this round.

**Check 5: Is the question about the intervention itself?** The focus belongs on the what and how of the device or drug, and detailed study design falls outside it.

Questions that pass all five checks are still capped at a maximum of 3-5, and each one should be focused.